# Case study: reading parking signs into JSON with Claude and an OpenAI client

A developer wanted to see how `claude-opus-5-6` handles photos of parking signs, using existing OpenAI SDK code and Anthropic's compatibility layer, which exists to test and compare model capabilities. The request went through three drafts.

**Draft one** sent each photo as a `file` content part. The layer returns a 400 error for `file` parts in `user` messages, as it does for `input_audio`. The developer switched to an array holding a `text` part and an `image_url` part, both supported. The image's `url` is fully supported, while its `detail` setting is ignored, so that line was deleted.

**Draft two** asked for JSON with `response_format` set to `json_object`, which is also a 400 error. So is `text`. The only accepted value is `json_schema` with `strict: true`. The developer considered a workaround: define a `record_sign` tool, mark it `strict`, and read its arguments. The layer ignores `strict` on `tools[n].function` and on `functions[n]`, so those arguments are not guaranteed to follow the schema. Strict validation of tools requires structured outputs on the native Claude API.

**Draft three** used `response_format` with `json_schema` and `strict: true`, and a schema kept within the JSON Schema limitations of structured outputs. The sentence explaining what a "restricted period" means had been written in `response_format.json_schema.description`, a field the layer ignores, so it moved to a `description` inside `schema`.